**Review of a plan to let Claude send messages through a connector**

**The plan.** A member of a Claude Team organization uses unified Claude, where chat and Claude Cowork share one conversation. He writes: "I'll stay in Auto permission mode. The connector tool that sends messages is set to **Needs approval**, so Claude will ask me first. I'll use Manual for that one step, then leave it unattended."

**Comment 1: Needs approval doesn't guarantee a prompt in Auto.** In Auto, Claude works on without asking about each step, and automated safety checks run before most actions. A tool set to **Needs approval** can run without asking unless a check flags the action. Auto can be the default on Pro, Max, Ultra, and Team plans, so check the mode before starting.

**Comment 2: consider Always ask.** The connector's **Permissions** tab may offer **Always ask**, after which Claude is built to ask before each use of the tool. Not every account has it, there are exceptions, and on Team and Enterprise plans the organization's settings take priority.

**Comment 3: the mode isn't set per step.** It applies to the whole conversation, though you can change it at any time. If Manual is your last choice in a browser or app, new conversations there keep starting in Manual. With no choice made, they start in the default.

**Comment 4: Auto may be unavailable.** Team and Enterprise admins can turn Auto off for the organization, which removes it as a choice.

**Comment 5: don't leave this task unattended.** Sending messages on your behalf, like changing important files, has real consequences. Watch the task, review what Claude does, and stop or redirect it if needed.